# Q&A: agents, bots, and Claude Approvals seats

In Claude Approvals, a `seats` set in `.claude/approvals.yml` names how many approvers a pull request needs and who they may be. A protected file, such as `REVIEW.md` at the repository's root, controls how reviews work.

**A cloud session pushed to my pull request. Do I still count as its author?**
You can, if you opened the pull request and the cloud session made the latest commit, signed it, and pushed it with your github.com account. You don't count this way when the pull request changes a protected file.

**Our bot opens pull requests. Does it fill a seat?**
A bot author counts without approving only when the set includes it, it opened the pull request, and it pushed the latest commit.

**What about an agent with its own user account?**
An agent working under a user account other than `claude` is a machine user, and it can count just as a person does. That extends to being the one person that a protected file needs.

**How do we keep a machine user out without repeating its login in every rule?**
Name the people list once under `locals` at the top of the policy file. A local can be text, a number, `true` or `false`, a list, or one map. Write `"@name"` where the value belongs, or copy a whole map into a rule with `use`.

```yaml
version: 1
locals:
  people: [humans, "!acme-ci"]
rules:
  - purpose: "Review settings take a person other than acme-ci."
    paths: ["**/.claude/**", "REVIEW.md"]
    nested: inherit
    verdict: { claude: comments, seats: [{ count: 1, from: "@people" }] }
  - purpose: "Everything takes two people."
    paths: ["**"]
    verdict: { claude: comments, seats: [{ count: 2, from: "@people" }] }
```

Here `"@people"` is the whole value of a people list. For protected files, the set belongs in a rule whose `paths` name them, marked `nested: inherit`.